**The "Default teammate model" setting (removed)**

"Default teammate model" was a setting in the `/config` menu of Claude Code, Anthropic's agentic coding tool, and it concerned the teammates in an agent team. Version 2.1.234 removed it. With the setting gone, agent-team teammates use the same model as the team's leader, unless the spawn that creates the teammate names a model.